An IT administrator at a regional logistics company looks after the coding assistant that its forty developers use, Claude Code. The company already keeps a list of the models that staff may pick from. The engineering lead has now asked that one particular model be taken off the table, and the administrator would rather not rework the allowed list to do it.

Claude Code has a managed setting for this case, named `deniedModels`. Admins use it to block specific models. It works alongside `availableModels`, the setting that lists the models available to a team, and the block holds even when `availableModels` allows the model. The administrator therefore names the unwanted model in `deniedModels` and leaves `availableModels` as it stands. A model that `availableModels` permits and `deniedModels` names is blocked in Claude Code.